**My nested Claude Code session mentions an "inherited CLAUDE_CODE_CHILD_SESSION marker." How do I keep this chat, and get saving back?**

This notice can appear when you start an interactive session inside another session that has saving turned off, such as a `claude -p --no-session-persistence` run:

```text
Transcript saving is off — inherited CLAUDE_CODE_CHILD_SESSION marker · restart with CLAUDE_CODE_FORCE_SESSION_PERSISTENCE=1 to keep future transcripts
```

Enter `/export` in the session to keep a copy of the current conversation. To have your next session saved, exit and start `claude` from your shell with `CLAUDE_CODE_FORCE_SESSION_PERSISTENCE=1` set:

```bash
CLAUDE_CODE_FORCE_SESSION_PERSISTENCE=1 claude
```